Architecture, memory management, latency and performance still call for domain expertise at DoorDash, but from much fewer people. In the model co-founder Andy Fang described on "Office Hours with Boris Cherny," a small number of specialists, such as iOS experts, act as gatekeepers: they figure out how to build agents that check for what they care about, or record their architectural principles in MD files. More engineers can then be generalists moving across the codebase, a mindset change Fang said people need to get more comfortable with.